**`credential_already_exists` when the types differ**

`credential_already_exists` (status `409`) calls for a deletion if your credential should replace an existing one of another type. Using the Claude Tag API, in beta and open to Claude Enterprise organizations only, delete the credential whose ID is in `error.details.credential_id` and then resend your request. Two risks apply: the deletion can't be undone, and the resent request can still fail with a different error. Read the credential before deleting it, because it might hold someone else's secret.